**Q: What should I tell Claude Opus 4.5 about palettes and page backgrounds? My instinct is a balanced mix of colors on a flat fill, since that seems safest.**

Anthropic's sample `<frontend_aesthetics>` system prompt, written to encourage distinctive front ends, advises against that. It asks the model to commit to one cohesive aesthetic and keep it consistent with CSS variables. On palettes its wording is blunt: "Dominant colors with sharp accents outperform timid, evenly-distributed palettes." IDE themes and cultural aesthetics are the suggested places to find inspiration. Flat fills are discouraged as a default too:

```text
- Backgrounds: Create atmosphere and depth rather than defaulting to solid colors. Layer
CSS gradients, use geometric patterns, or add contextual effects that match the overall
aesthetic.
```

So ask for dominant colors with sharp accents and a background that has depth.